**When an egress list of objects leaves the built-in browser unrestricted**

In Claude Desktop on third-party (3P), an egress host list made entirely of objects places no limit on the built-in browser. The browser counts only those entries of `allowedEgressHosts` that aren't objects.

An administrator who wants such a list to permit no site at all keeps the objects and adds one more entry, `"none.invalid"`. If the site policy is `block` and devices run Claude Desktop 20.12914.0 or later, there's a second step: clear `builtinBrowserAllowedDomains`, since Claude can still open the sites named there despite `"none.invalid"`.